**Headline numbers from Anthropic's AppFolio case study?**

Anthropic's case study on AppFolio, a real estate software company, reported four results from its use of Claude. Adoption rates tripled, which the study credits to the faster response times of Claude 3 Haiku. Property managers saved an average of 11 hours weekly on communications. AppFolio processed over half a million AI-suggested responses. Message response time dropped by an average of 26 seconds. AppFolio achieved these results running Claude in Amazon Bedrock as part of Realm-X, the generative AI solution built into its platform.